Redone work and re-explained constraints are two costs of a weak summary. To prevent them, a prompt for Claude Fable 5.1 asks for enough relevant information "such that this conversation will be continued by a new context window without needing to redo work or be reprovided with relevant constraints or context." The same prompt starts with "Summarize the transcript inside <summary></summary> tags." This text is the client-side compaction instruction, used on Claude Platform when an application's own code summarizes a long conversation.